**Q: Checking CA fingerprints after revoking a setup token on a Claude Enterprise MCP tunnel. Our staging install is shut off, so I can ignore it, right?**

Include it. Print the certificate authority (CA) fingerprint of every install of the tunnel, counting stopped installs and installs that share a cluster or host with another one. The Owner then compares the set with **Certificates** on the tunnel's page in claude.ai.

Target each install individually. On Helm, use that install's own name and cluster context. On Docker Compose, use that install's own deployment directory.

Two cases affect what you should expect to see. A host that was added beside a running Docker Compose install uses its first host's CA. If your network has a forward proxy, don't expect that proxy's CA among the tunnel's listed certificates.